`pause_turn` is a Claude API `stop_reason` value showing that the loop Anthropic runs for server-executed tools stopped at its iteration limit with the work unfinished. The way to handle it is to re-send the conversation. The new request must include the paused response itself along with the earlier messages. With that response in the conversation, the model continues from where it left off.